A sales trainer finds that her remote sessions feel one-sided. She asks the in-house developer for audience questions, short quizzes, thumbs-up reactions, a shared drawing space and handouts that open inside the call.

On Windows, the Zoom Meeting SDK covers each request with its own controller. The Zoom plugin's singleton hierarchy guide lists all five as Windows-only:

- Webinar Q&A uses `IMeetingQAController`, from `GetMeetingQAController()`.
- Polls and quizzes use `IMeetingPollingController`, from `GetMeetingPollingController()`.
- Emoji reactions use `IEmojiReactionController`, from `GetMeetingEmojiReactionController()`.
- The collaborative whiteboard uses `IMeetingWhiteboardController`, from `GetMeetingWhiteboardController()`.
- In-meeting document sharing uses `IMeetingDocsController`, from `GetMeetingDocsController()`.

The SDK keeps one controller per feature domain, so the developer fetches each from the meeting service after joining:

```cpp
IMeetingPollingController* pollingCtrl = meetingService->GetMeetingPollingController();
IEmojiReactionController* emojiCtrl = meetingService->GetMeetingEmojiReactionController();
```